"Is this tool meant for people like me, or mainly for programmers?" A strategy consultant who spends his days in spreadsheets and presentations asks this when a colleague recommends Claude, Anthropic's AI model.

Anthropic took a position on that question in its on-demand webinar "How to transform work with Claude for Excel and Claude for PowerPoint." The company said Claude was "now purpose-built for the workflows that matter most for finance analysts, consultants, and many more." Consultants appear by name in that claim, next to finance analysts, and the list is left open to other roles.

As the reason, Anthropic pointed to what it called significant new improvements and gave four examples: Claude Opus 4.6, Cowork, Claude for Excel and Claude for PowerPoint. The consultant can watch the webinar to learn about these updates, which Anthropic says turn Claude into a collaborator that speeds up important work.